**Q: Fable and Mythos in Claude Managed Agents: is it just the latest version of each, or older ones too?**

Older ones are supported too. The Claude Managed Agents beta covers three versions of each family, and the version numbers match across the two:

- `claude-fable-5-2` and `claude-mythos-5-2`
- `claude-fable-5-1` and `claude-mythos-5-1`
- `claude-fable-5` and `claude-mythos-5`

One more ID completes the set, `claude-mythos-preview`, which has no Fable counterpart among the supported models. That makes seven IDs: three Fable and four Mythos. The model is chosen when you define the agent, so with the Python SDK you pass one of these strings as `model` in `client.beta.agents.create`.